**`inferenceModelPricingEnabled`, `inferenceModelPricingMultiplier` and `inferenceModelPricing` in Claude Desktop**

These three managed configuration keys arrived together in Claude Desktop v1.37937.0, released on 2026-08-25, and all of them concern cost estimates. `inferenceModelPricingEnabled` is a `boolean` that controls whether estimated cost is shown. `inferenceModelPricingMultiplier` is a `number` that acts as a price multiplier. `inferenceModelPricing` is an `object[]`, an array of objects that holds the model pricing. The names are MDM key names, meaning the names used when an administrator deploys configuration through a plist or the registry.